Ben has a zip file ready for reviewing prior authorization requests, but when he looks around Claude.ai he finds nowhere to upload it. There is no skills area on his screen and no Add option, and he starts to suspect he downloaded the wrong thing.

An individual Claude user normally adds the Prior Auth Review sample skill by opening skills in Claude and selecting Add. When skills or Add don't appear, the setting to check is code execution. Ben should search Settings for "Code execution" and make sure it is on. The route differs if his account belongs to a Team or Enterprise plan: in that case he should contact his team admin. Once Add is available, he selects it, chooses the upload option, and picks the skill zip file that he has already reviewed and adjusted to his workflow.